A conference producer's lineup changes weekly: presenters confirm, send new details, or withdraw. Her contractor is automating those changes in Zoom Events and has to know which permissions the app requires.

The Speakers group covers this work with five endpoints. In the partner-built Zoom plugin in Anthropic's knowledge-work-plugins repository, the granular OAuth scopes reference gives each Zoom Events endpoint its scope, the permission string that goes with it. Listing speakers uses `zoom_events:read:list_speakers`, and getting one speaker uses `zoom_events:read:speaker`. Creating a speaker takes `zoom_events:write:speaker`, updating takes `zoom_events:update:speaker`, and deleting takes `zoom_events:delete:speaker`. Each is also offered with the `:admin` suffix, for instance `zoom_events:write:speaker:admin`.

Confirmations, edits and withdrawals map to the write, update and delete scopes. Reading the whole lineup and reading a single entry are two separate read scopes.